"Artifact gap" labels the one kind of failure that the ordinary `/claude-api hillclimb` loop was designed to fix. The artifact is the part of the Claude-powered app being tuned against the eval, and the gap is a fact that the model needed and never had. The evidence is in the transcript, where the model is seen guessing or searching. For cases with this label the process stays the same: content rounds of analyze, apply and run continue.